A regional manager oversees several plants and is tired of hunting for the newest copy of each one's daily page. She wants one link per plant and a clear sign of how fresh it is.

The morning-plant-pulse skill in Anthropic's Claude for Manufacturing plugin keeps one dashboard per site, titled "<Site>: Operations Command Center". For a site named Fairview that is "Fairview: Operations Command Center". The first run creates it, and later runs update it in place, so nobody has to save over yesterday's page. The header reads "Updated [timestamp] · data as of [timestamp]", which shows the time of the update and the time of the data separately. Beneath it are two panels: Today, for the production day's report, and Trend, for the last 14 and 30 days.